The Configuration Interaction Audit in the Claude Security plugin for Claude Code has defined limits. It covers runtime configuration, meaning the config file and CLI, and excludes compile-time configuration. It analyzes only combinations connected in code. Interactions mediated purely through data values and shared state, with no shared predicate, initialization or enforcement point, are caught only when their influence reaches an enforcement point. Claude is told to name that residue in the results rather than paper over it.